**`BetaComputerToolUseBlock`**

`BetaComputerToolUseBlock` is a union in the Claude beta Messages API with 17 member block types, one for each computer action. The actions are key, hold key, type, cursor position, mouse move, left mouse down, left mouse up, left click, left click drag, right click, middle click, double click, triple click, scroll, wait, screenshot and zoom. Member names put the action between a common prefix and suffix:

```
BetaComputerKeyToolUseBlock
BetaComputerLeftClickDragToolUseBlock
BetaComputerZoomToolUseBlock
```